**Why Claude already knows things in a private channel**

Members of a private channel may find that Claude is already aware of context it picked up in public channels of the same workspace. Their private work, in turn, contributes nothing back to that shared pool. The pool is Claude Tag's workspace notes, which Claude saves in public channels. Private channels get the benefit of those notes without being a place that adds to them.